**Is there a way to do my Carrefour grocery shopping from inside Claude?**

Yes. Carrefour has a plugin in the Claude marketplace, listed at claude.com/marketplace/plugins/carrefour, and it is meant for grocery shopping through Claude. The listing is written in French and carries the tagline "Faites vos courses rapidement", which translates as "Do your shopping quickly". An "Add to Claude" button appears on the listing page. Its pitch is that you put your shopping request to Claude and Carrefour answers: "demandez à Claude, Carrefour vous répond !"